**Q: Sonnet 5 vs. Haiku 5.5 as the starting point for Claude Sonnet 5.6. Overlap? Differences?**

On top of the steps that every starting model follows, the two Messages API checklists share three:

* Use `auto` with strict tools in place of forced tool use.
* Replace any advisor that Claude Sonnet 5.6 rejects, and expect encrypted advice.
* Limit batch requests to 128,000 output tokens.

Each model then has one instruction that the other lacks, and both concern existing conversations. Coming from Claude Sonnet 5, replay stored conversations through the account that produced them. Coming from Claude Haiku 5.5, apply any step that changes your system prompt or tools in new conversations.